Every night, a logistics company's script compares its checked-in definition of a shipment-tracking agent with what Claude Managed Agents returned when the agent was last updated. The script keeps reporting a difference in the model settings, although nobody has edited anything. The developer sent this `model` value:

```json
{"id": "claude-opus-5-6", "effort": "high"}
```

The mismatch comes from how the agent create and update responses report the configuration. They echo the effort level in object form, so the string `"high"` comes back like this:

```json
{"effort": {"type": "high"}}
```

These responses also fill in any `model` fields that the request omitted with their default values, so the returned object can hold more than was sent.

To stop the false alarms, the script should read the level from `effort.type` in the response, or store `{"type": "high"}` in its own definition, which is also accepted as input. It should compare only the fields that it sets.